**Q: Our Claude Desktop policy on Windows lives under HKLM. I was going to drop the sign-in restriction key into HKCU so it's per user. Will that work?**

It won't. Claude Desktop ignores user policy (`HKCU`) when machine policy (`HKLM`) holds any value, so a key placed in `HKCU` has no effect while your other keys are in `HKLM`. Put `forceLoginOrgUUID`, the key that limits standard Claude Desktop sign-in to your organization, in the same registry hive as the managed profile's other keys, which in your case is `HKLM`. Create it as a String value (`REG_SZ`) holding your Claude organization's ID. Devices need Claude Desktop 2.37337.0 or later, because earlier versions ignore the Enterprise Admin Console when this key is set.